**The Enterprise-Managed Authorization Interest Group**

The Enterprise-Managed Authorization (EMA) Interest Group of the Model Context Protocol (MCP) no longer stands as a separate group; it has been folded into the MCP Authorization Interest Group. Its Discord channel, `#enterprise-managed-auth-ig`, is archived as read-only. The channel covered EMA extension interoperability across identity provider (IdP), client and authorization server and was active at consolidation. That work continues in the EMA interop thread in `#auth-ig` and in deployment-report slots on the Auth IG Call.